The Code with Claude London session "From idea to income: how I built an AI-powered murder mystery game business with Claude" (a title that comes from its URL) lists three subjects in its description. One of them is a generation pipeline for print-ready PDF kits. The other two are multi-character narratives with interlocking clues and automated cross-border VAT compliance.